Before a rollout at a logistics company, a reviewer asks which files Claude can touch during a casual conversation in Claude Desktop on third-party (3P).

In Chat, the surface for quick questions and drafting, Claude cannot read or write the filesystem beyond these places:

- the conversation's own uploads directory and scratch directory, its per-conversation working area
- its own transcript and saved tool results, read-only
- the memory that the conversation uses
- live artifacts (interactive pages), designs, and slide decks, which Claude can change only with its artifact tools

Two reading exceptions apply. Claude can read folders added to a project when the conversation is inside that project, and in Claude Desktop 19.56994.0 or later it can read the user's earlier chats and tasks. These limits bind Claude. A loaded plugin's hooks and mods run on the device as the user.